# Plan review: moving agent workloads to a new Azure subscription on Claude in Microsoft Foundry

A proposal moves a server running self-hosted Claude Managed Agents from a Foundry resource in subscription A to a new one in subscription B. Anthropic has enabled legacy zero data retention (Legacy ZDR) for subscription A. The company also has a Claude Console organization with zero data retention (ZDR). The proposal makes three claims.

> "Subscription B inherits Legacy ZDR from subscription A."

**Reviewer:** It doesn't. On Foundry, Anthropic enables Legacy ZDR for a particular Azure subscription, and ZDR on another subscription doesn't carry over. In B it is off until Anthropic enables it there.

> "The Console organization's ZDR protects us in the meantime."

**Reviewer:** A Console organization's retention settings don't apply to calls made through Microsoft Foundry, whatever kind of ZDR they include. Remove this line.

> "Agent traffic is a special case, so the subscription doesn't matter."

**Reviewer:** The subscription is what matters. Legacy ZDR covers the server's model calls like other Foundry calls when it is enabled for the subscription holding the Foundry resource. After the move, that is B.

**Requested changes:**

- Ask the Anthropic account team or the Microsoft seller about B's retention settings, since Anthropic configures retention for each subscription.
- Request Legacy ZDR for B through either contact if the workload is to keep it. It is available to eligible customers and needs Anthropic's approval.